The Financial Analysis plugin is a further route to the starter skills, the ready-made workflows that Anthropic shipped for Claude for Excel and Claude for PowerPoint. It auto-installs on both add-ins. When new skills are added to the plugin, they become available without any additional setup on the user's part.